# Worked example: three developers, three sign-ins in the Claude Code VS Code extension

Mara, Tomas and Lin each use the Claude Code extension for VS Code, and each has a different kind of account.

**Mara** has a Max plan, so she clicked **Claude.ai subscription** on the chat panel's sign-in screen. Wanting to know how much of her plan remains, she types this in the prompt box at the bottom of the panel:

```text
/usage
```

A dialog opens. Because she signed in with a claude.ai subscription, it draws bars for her plan limits and breaks down what counts against them.

**Tomas** pays for API usage. He clicked **Anthropic Console**, and Claude Code created an API key in his Claude Console organization. The same `/usage` command gives him different figures: the cost of this session and its token usage. An API key carries no plan limits, and every sign-in without plan limits gets this view, including a third-party provider such as Amazon Bedrock.

When Mara and Tomas compare screens, the difference is expected behavior, since the contents of the `/usage` dialog follow from how each person signed in.

**Lin** works for an organization that provides Claude through its own Claude apps gateway. Her computer has the gateway URL set and runs Claude Code v2.1.316, the minimum version for signing in to a gateway from the chat panel. Neither of her colleagues' buttons applies to her. On the sign-in screen she looks for the one labeled **Cloud gateway** and clicks it to start the gateway sign-in.